An Instagram reel announcing what a team had shipped came out of an internal Atlassian demo, made by an agent that lacked both Instagram access and a built-in way to create video. Starting from a Jira board, the agent used Teamwork Graph, Atlassian's map of connected objects across apps, to follow context into Figma designs and Google Docs, then located libraries for generating video and wrote its own script. Its only stop came when an Instagram account was needed, and a human supplied one. The agent was Rovo Max. "All of that is powered by Claude," said Atlassian's Head of AI, Sherif Mansour, in Anthropic's case study.